**What does Claude have to confirm before the earnings-analysis skill lets it move on from finding the latest quarter?**

A mandatory verification checklist has to be completed in full. The workflow of the earnings-analysis skill, in Anthropic's anthropics/financial-services repository, tells Claude not to proceed until all of these are verified:

- Today's date is written down.
- An active search was made using "latest earnings" or "most recent earnings."
- The earnings release date was found.
- The release is within 3 months of today ("do the math!").
- The quarter was not assumed from today's date alone.
- The actual press release confirming the quarter or period can be seen.
- The earnings materials were opened and read, not just assumed to exist.